**How do I restrict web fetching and uploads to claude.ai from Claude Code? Is it the same setting for both?**

They share one setting and each has a second one of its own. In Claude Code managed settings, `permissions.deny` applies to both paths.

For the WebFetch tool, the second control is `allowManagedPermissionRulesOnly`. For tools that upload to claude.ai, such as Artifact, the second control is `enableArtifact`.

| Path | Managed controls |
| - | - |
| WebFetch | `permissions.deny`, `allowManagedPermissionRulesOnly` |
| Uploads to claude.ai, such as Artifact | `permissions.deny`, `enableArtifact` |

Auditing works the same way for both. Claude Code's OpenTelemetry export records them in the `tool_decision` event, which shows whether a call was allowed or denied, and in the `tool_result` event.